**Telling the Claude API which RBAC Role to fetch**

To choose the role that the Get RBAC Role endpoint returns, a caller writes the role's ID into the URL path. For the role whose ID is `rbac_role_016J8xVtKpDq3Wy9ZmN2hR4s`, the request line is:

```
GET /v1/organizations/rbac_roles/rbac_role_016J8xVtKpDq3Wy9ZmN2hR4s
```

That final segment is a string, and it is the endpoint's only path parameter, named `rbac_role_id`. RBAC means role-based access control, and this Claude API endpoint can be used only by Claude Enterprise organizations.